Kwame runs the documentation website for an open-source charting library. Developers tell him they point Claude Code at his pages, and he would like to recognize those visits and make sure his crawler rules let them through.

Claude Code reads web pages with its `WebFetch` tool. In version 2.1.83, Anthropic changed `WebFetch` to identify itself as `Claude-User`. The stated purpose is to let site operators recognize Claude Code traffic and allowlist it through `robots.txt`, the file in which a site tells automated visitors what they may access. Kwame now has a name to look for and to write into his `robots.txt` rules: `Claude-User`. The release also reduced how much memory `WebFetch` uses at peak when it loads large pages.